A ski resort's snowmaking planner closes out helper conversations with a cleanup job. Now that the main agent consults a stronger model for direction, the developer asks two things: does the job have to start and stop those conversations, and how can it recognize them?

No client management is needed. In Claude Managed Agents (beta), that stronger model is the advisor. For each consultation, the platform spawns a thread named `anthropic.advisor`, and the thread terminates itself when done.

The reserved name appears in a different field depending on the event:

| Event | Field holding `anthropic.advisor` |
|---|---|
| Lifecycle events such as `session.thread_created` and `session.thread_status_terminated` | `agent_name` |
| `agent.thread_message_received`, the advice delivered to the primary thread | `from_agent_name` |

The cleanup job can skip threads whose `agent_name` matches. Code that looks for the advice itself should check `from_agent_name`, since that is where the delivery event names its sender.